A rep with no calendar connected can still get a weekly briefing on external calls by listing those calls directly. Claude is instructed to request three details for each upcoming external call: the company name, the date/time and the attendee names. This path is Option B in the first step of weekly-prep-brief, a skill in the partner-built Common Room plugin, and it applies only when no calendar is connected.